**Which tools does the Campaign Monitor plugin for Claude expose for reporting and audience work? I want the actual identifiers.**

Setting aside the email drafting tools, the Campaign Monitor plugin for Claude lists nine. Three retrieve campaign information: `get_campaign_performance`, `get_campaign_content` and `get_campaign_screenshot`. There is also `audit_campaign`, plus `call_get_api`. The other four deal with subscriber lists and segments: `list_subscriber_lists`, `get_segmentation_capabilities`, `preview_segment` and `create_segment`. Users don't have to name these, as the plugin is designed for plain-language requests such as "Audit my latest draft against email best practices." The remaining tools in the plugin carry the `draft_campaign_` prefix.